A code comment in a bakery chain's ordering tool reads "nothing from these packages is kept," written when the team began sending Claude folders of instructions for weekly order sheets. A new engineer wonders whether the comment is accurate.

It isn't. Those folders are Agent Skills, Anthropic's feature for extending Claude with organized instructions, scripts, and resources, and Agent Skills used through the API are not eligible for zero data retention (ZDR). Skill data is retained according to the standard policy instead. The feature itself has stable status and works through the Messages API together with the code execution tool, so the ordering tool can keep using it. The comment should be rewritten to say that ZDR does not cover Agent Skills and that standard retention applies to Skill data.